To speed up a supported model in Claude Code, or to return it to standard speed, you flip fast mode on or off. VS Code extension users can do this with the **Toggle fast mode** command. Another route is to type `/fast`, use Space to choose the state and hit Enter to confirm it. These steps don't carry over unchanged to Google Cloud: on Agent Platform and on Claude Models on Google Cloud (Anthropic managed), `/fast` and the `fastMode` setting behave differently.